Hana approved an MCP server's sign-in in her laptop's browser and landed on an `http://localhost:` page that won't load. She is signing in for a Claude Desktop SSH session on a Linux remote machine. The server's `claude_desktop_config.json` entry runs `mcp-remote` without an `env` block, and that command is still running in her first remote terminal.

She can ignore the page load error and copy the full URL. In a second terminal on the remote machine, she runs this command, which shows no prompt, then pastes the URL and presses **Enter**:

```bash
read -r url && printf 'url = "%s"\n' "$url" | curl --noproxy localhost -K -
```

The output includes `Authorization successful!`. Hana presses `Ctrl+C` in the first terminal, enters `/mcp` in Desktop's prompt box, and selects **Reconnect** in the server's row.